**Error messages while creating Agent Proxy certificates**

Three messages signal a refusal during certificate setup for Claude Code's self-hosted Agent Proxy (public beta):

```text
Set PROXY_SAN first
/etc/agent-proxy already holds certificates
Another account owns or can write /etc/agent-proxy
```

The first appears when the address variable was never changed from its placeholder. The second means `interception-ca.pem` or `tls.crt` already exists in the folder. The third reports unsafe ownership or write permissions on it. All three come from the proxy's CA script, which creates its certificate authorities. Someone who hits the second message while trying to renew the listener certificate or change its address should replace the serving CA.